**Q: Claude for Excel mentions Assumptions!C7 in the sidebar. Fastest way to find it?**

Click it. When Claude flags a cell reference in the Claude for Excel sidebar, clicking the reference makes Excel jump to that cell, so `Assumptions!C7` takes you to cell C7 on the Assumptions sheet.

Check the number there before you agree to change anything. If the flag says that C7 holds an FY28E gross margin of 43.0% that management didn't support on the earnings call, confirm that the cell shows that value, then decide whether to keep or revise it. In a post-earnings model update, the decision on each edit is yours.